plugin-structure is a skill in plugin-dev, Anthropic's toolkit for developing Claude Code plugins. It is meant for starting a new plugin, organizing components or configuring the plugin manifest. The skill covers the standard plugin directory structure and auto-discovery, the `plugin.json` manifest format and all of its fields, and the organization of commands, agents, skills and hooks. It also explains `${CLAUDE_PLUGIN_ROOT}` usage and file naming conventions.